**The `BetaSpendLimit` object returned by Set Spend Limit**

`BetaSpendLimit` is what the Claude API's beta Set Spend Limit method (`POST /v1/organizations/spend_limits`) returns. It describes a configured cap on metered spend for one scope and period, and has `"type": "spend_limit"`. This example 200 response includes a nested `auto_raise` object.

```json
{
  "id": "id",
  "amount": "50000",
  "auto_raise": {
    "expires_at": "2019-12-27T18:11:19.117Z",
    "reverts_to": {
      "amount": "50000",
      "type": "amount"
    },
    "spend_limit_increase_request_id": "spend_limit_increase_request_id"
  },
  "created_at": "2019-12-27T18:11:19.117Z",
  "currency": "USD",
  "is_enabled": true,
  "period": "daily",
  "scope": {
    "type": "user",
    "user_id": "user_01WxYzAbCdEfGhJkMnPqRsTu"
  },
  "type": "spend_limit",
  "updated_at": "2019-12-27T18:11:19.117Z"
}
```